**Checking where dialog falls in a generated video**

When a Claude agent creates a video, it needs a way to confirm that the dialog has been placed correctly. Caption files that carry timestamps give Claude something to check the placement against. A developer can ask for this check with a line in the system prompt telling Claude to produce the captions and use them for verification. The tool that generates them is whisper.cpp, which Claude runs through the bash tool.